**"Message read": a Safety Cases API term**

"Message read" is the short name for a request to read a flagged message through the Safety Cases API. Troubleshooting for this API is organized by what the API returned, and many symptoms concern message reads in particular, such as a 401, a 403, or a response with no content. For an error that Safety Cases API troubleshooting doesn't list, consult the Compliance API's error-handling guidance, "Handle Compliance API errors."